Jailbreaks and prompt injection are listed vulnerabilities of Claude's computer use tool, the tool that gives Claude screenshot, mouse, and keyboard control of a desktop. Any frontier AI system can be affected by them, and computer use on a model such as Claude Opus 5.5 is no exception. Prompt injection here includes instructions embedded in a webpage or an image that Claude encounters while working. Developers should apply the security precautions for computer use, and should always carefully review and verify both Claude's actions and the logs of those actions.